On Sunday morning, Aoife will take a hotel group's booking database offline for an upgrade. Monitoring will notice, and she does not want colleagues woken for planned work.

A PagerDuty maintenance window fits this case: it suppresses incident creation for a service over a time window. The pagerduty-api skill in Anthropic's claude-tag-plugins repository gives `POST /maintenance_windows` for creating one, with this body:

```json
{"maintenance_window":{"type":"maintenance_window","start_time":"<start>","end_time":"<end>","description":"Booking database upgrade","services":[{"id":"<service id>","type":"service_reference"}]}}
```

Aoife sets `start_time` and `end_time` around the upgrade and lists the affected service in `services` as a `service_reference`. If the work is going to run long or gets cancelled, `GET/PUT/DELETE /maintenance_windows/{id}` reads, updates or deletes that one window. A GET on `/maintenance_windows` shows the existing windows.